Two consultants compare notes before connecting Claude Code to their clients' analytics. Annelise's client has a PostHog account on the EU Cloud. Rafael's client runs PostHog on its own servers. Both want to know whether their arrangement will work and what to change.

The PostHog plugin for Claude Code addresses both cases, each with a different setting. According to the plugin's marketplace listing, EU Cloud users can append a region parameter to the MCP URL, where MCP is the Model Context Protocol. Annelise adds this to the end of that URL:

```
?region=eu
```

Self-hosted PostHog instances are supported through an environment variable instead, so Rafael uses this one:

```
POSTHOG_BASE_URL
```

The listed setup for the plugin is to install it with `claude plugin install posthog` and then authenticate via OAuth using the `/mcp` command.